**Who at my company gets emailed when our key or bucket has trouble with Claude, and can I trust the workspace list in that email?**

When a customer-managed encryption key or a customer-owned storage bucket fails or recovers, Anthropic usually emails the organization members who can manage encryption keys, such as those with the `admin` role. The bucket emails don't require you to have a key. These messages come in addition to the `external_key.*` and `external_storage.*` organization webhook events, which are in beta on the Claude API.

Treat the list as partial. A key failure email names workspaces that your key management service recently refused, but it might leave some out. For the full set, list workspaces with `include_default=true`, match `external_key_id`, and send a Messages API request in each.